**Configuration review: gateway rollout for Claude Desktop on 3P**

A colleague submitted this list of managed-configuration keys for a gateway connection in Claude Desktop on 3P (third-party), with an intended use beside each one.

| Submitted key | Intended use |
| - | - |
| `inferenceGatewayBaseUrl` | Gateway base URL |
| `inferenceGatewayOidc` | Gateway SSO identity provider |
| `inferenceIdpAuthFlow` | Gateway sign-in flow |
| `inferenceCredentialHelper` | Helper script |

**Comment 1: the base URL row is right.** `inferenceGatewayBaseUrl` is the gateway base URL. Related gateway keys to consider are `inferenceGatewayAuthScheme` (Gateway auth scheme), `inferenceGatewayApiKey` (Gateway API key) and `inferenceGatewayAutoModeServerChecks` (Server-side Auto mode checks). The stream idle timeout is `inferenceStreamIdleTimeoutSec`, whose name has no "Gateway" in it.

**Comment 2: the sign-in rows mix two pairs.** There are two sets of OIDC (OpenID Connect) sign-in keys. `inferenceGatewayOidc` (Gateway SSO IdP (OIDC)) goes with `inferenceGatewayOidcAuthFlow` (Gateway sign-in flow). `inferenceIdpOidc` (Identity provider (OIDC)) goes with `inferenceIdpAuthFlow` (Identity provider sign-in flow). The third row takes its key from the second pair but describes the first. For the gateway sign-in flow, change it to `inferenceGatewayOidcAuthFlow`.

**Comment 3: the helper row may be incomplete.** `inferenceCredentialHelper` configures the credential helper script. Windows has a dedicated key, `inferenceCredentialHelperWindows`, shown as "Helper script (Windows)". If the script takes arguments, the key for them is `inferenceCredentialHelperArgs` (Helper script arguments).